Claude Code, Anthropic's command line tool for agentic coding, installs with one npm command, according to the company's article "Fix software bugs faster with Claude," dated October 28, 2025:

```
npm install -g @anthropic-ai/claude-code
```

The article presents this step for developers who are ready for deep investigation, meaning autonomous debugging across an entire codebase. The package name in the command is `@anthropic-ai/claude-code`.